**Leftover files after the database is gone**

The test agents for a wedding seating planner are gone, yet the draft charts they wrote still take up disk space. The developer had deleted the database of his self-hosted Claude Managed Agents Docker Compose stack (the single-machine development setup) and assumed that covered everything.

Session files live in their own Docker volumes, labeled `cma-server.project=cma-server`. A full, permanent erase takes two commands, database first and volumes second:

```bash
docker compose down --remove-orphans -v
docker volume rm $(docker volume ls -q --filter label=cma-server.project=cma-server)
```

Those commands assume that no custom Compose project name was set. Had he named his project `seating`, he would export `COMPOSE_PROJECT_NAME=seating` before both commands and change the filter in the second one to `label=cma-server.project=seating`. Skipping those changes risks erasing the data of a different stack.